Whether an agent is saved decides which name it carries in the subagent and workflow settings of the Anthropic Terraform provider's `anthropic_beta_agents` data source. A saved agent, resolved to a specific version, is a predefined agent. One that is not saved is an inline agent. The `enabled` blocks of `subagents` and `workflows` under `items.multiagent.multiagent_20261001` each give the two kinds their own read-only attribute:

```text
predefined_agents (Attributes List)
inline_agents (Attributes)
```